"A signups chart" was all that a growth marketer at a meal-kit company typed. What she really needed was to see which channels had gained or slipped since last month, and her company's warehouse has several tables with similar names.

Two changes to the request help in Claude Data. First, she should say what she wants to know, not just what to chart. "How do this month's signups by channel compare with last month's?" gets further than "a signups chart." Second, if the data lives in a specific table or app, she should name it in the request. Claude then writes the queries and builds the result from that question. Claude Data is available on Pro, Max, Ultra, Team, and Enterprise plans.